Failure handling is the Inference hooks setting that applies when no verdict can be obtained from a Claude Enterprise organization's AI security server. Three situations invoke it: the server is unreachable, it returns an error, or it fails to respond within the verdict timeout (5 seconds by default). The organization's choice then determines the outcome. One option blocks the request, and the other allows it to proceed without inspection.